**Getting STAAD.Pro in place first**

A download of STAAD.Pro is available from Bentley at www.bentley.com/software/staad, and that is the starting point for anyone who wants Claude to work on STAAD.Pro models but lacks the software. Installing it is one of two conditions, because the local copy also has to be running. Both conditions are requirements of the OpenSTAAD MCP Server, the Claude marketplace plugin made by Bentley Systems Inc.